# How to Take a Feature Branch to a Pull Request with the Commit Commands Plugin

Anthropic's Commit Commands Plugin adds git slash commands to Claude Code. Its README describes a feature branch workflow that uses two of them:

```bash
# Develop feature across multiple commits
/commit  # First commit
# More changes
/commit  # Second commit
# Ready to create PR
/commit-push-pr
```

1. **Check the setup.** You need Git installed and configured, and a git repository with a remote. For the final command you also need the GitHub CLI (`gh`) installed and authenticated, and a remote named `origin`.

2. **Commit as you develop.** Run `/commit` each time a piece of the feature should be recorded. The README recommends it for routine commits during development. Review the staged changes before committing.

3. **Read each message.** Claude generates the commit message for you. The README's advice is "Trust the automated message, but verify it's accurate".

4. **Finish and test.** Hold off on the last command until all your changes are complete and tested and you are ready to create a pull request (PR).

5. **Run `/commit-push-pr`.** The command creates a new branch if you are currently on main, stages and commits your changes, pushes the branch to origin and creates the pull request using `gh pr create`. It then gives you the PR URL.

6. **Review the pull request.** Read the PR description that Claude generated and edit it if needed.